**Briefing: the four surfaces beyond the website policy**

*Subject: the policy-monitor skill in the `privacy-legal` plugin, anthropics/claude-for-legal*

The skill holds that a website privacy policy is only one place where a company makes binding privacy commitments. It names at least four others that regulators examine for inconsistencies, and it wants a sweep to cover all of them.

**Cookie consent banners and CMPs.** A consent management platform (CMP) promises particular cookie categories and purposes. A policy that says "we use analytics cookies" conflicts with a CMP that offers "strictly necessary only." According to the skill, both EU DPAs (here, data protection authorities) and the FTC have enforced against CMP misconfigurations.

**App store privacy labels.** The skill describes Apple App Privacy, known as the "nutrition label", and Google Data Safety as self-declared and FTC-enforceable. Revising the policy while leaving the App Store label unchanged produces a material inconsistency that regulators can see. The checks are when the label was last updated and whether it matches the policy's data categories, purposes and sharing.

**In-product consent flows.** These are the screens where users make data-use choices: onboarding consents, settings toggles and "we've updated our policy" dialogs. The policy states what the company does, the flow records what the user agreed to, and the two should match.

**Sector-specific notices.** GLBA privacy notices, HIPAA NPPs (Notices of Privacy Practices), FERPA directory notices and COPPA direct notices carry update obligations of their own and must stay consistent with the general policy.

**Action.** Add fields to the practice profile, the plugin's record of the team's positions, for each surface's location and last-updated date. The sweep uses them to check every surface against the current policy and flag divergence.